The Join Meeting Pattern, an Electron Meeting SDK example in the partner-built Zoom plugin of Anthropic's knowledge-work-plugins repository, ends its five-step flow with two steps that follow the join/start meeting API call. In step four the app waits for in-meeting callbacks. In step five it initializes the required controllers, which the pattern lists as "audio/video/chat/share/participants". Controller initialization therefore comes last, once the in-meeting callbacks have arrived.